Only a company name appears on the quote that Karim, a restaurant owner in Marseille, received for a kitchen refit. He wants to know who runs the firm, where it is based and whether it is still in business before he signs.

With the Contract-Factory — Sociétés & SIREN plugin for Claude, a French company can be searched by its name or by its SIREN number, so the name on the quote is enough to start. The plugin then returns the company's full profile, drawn from the National Business Register (RNE). That profile covers the legal name, legal form, share capital, registered office, APE/NAF activity code, directors, and whether the company is active or struck off. Karim's three questions map to the directors, the registered office and the status. The plugin's tools include `search_company` and `get_company`.